**Organization roles and Workspace roles**

Organization-level roles in the Claude Console serve as a baseline for what a person can do. Workspace roles build on that baseline and can grant additional permissions. As an example, a person whose organization-level role is User can be granted Admin permissions within specific Workspaces.